`experimental-ext-interceptors`, `experimental-ext-variants` and `experimental-ext-tool-annotations` are three repositories that hold Experimental extensions to the Model Context Protocol (MCP). The interceptors repository deals with intercepting, validating and transforming operations such as tool calls and resource reads. The variants repository lets a server expose several variants of itself, from which a client chooses. The tool annotations repository contains draft tool annotations for action metadata and trust. All three are Experimental, so their designs may change without notice or disappear.